**Shape of `sandbox.network.tlsTerminate`**

The experimental Claude Code key `sandbox.network.tlsTerminate`, which makes the sandbox proxy terminate TLS, takes an object. The object has two optional string fields, `caCertPath` and `caKeyPath`, and each is a file path. An empty object generates an ephemeral certificate authority for the session:

```json
{
  "sandbox": {
    "network": {
      "tlsTerminate": {}
    }
  }
}
```

Filling in `caCertPath` and `caKeyPath` makes the proxy use your own certificate authority instead.